Reads of Claude Design project content are no longer recorded by the Compliance API. A feed from `GET /v1/compliance/activities` can still contain such events for reads from the period when the type was active. In them the actor is the person who did the reading, and the `surface` field tells apart project opens, full-content reads, single-file reads, saved-version reads and export requests. The retired activity type that these events carry is `design_project_viewed`.